The native Claude API is the interface to choose when Claude's thinking has to be visible, because it can return summarized thinking. Claude's OpenAI SDK compatibility layer, which exists chiefly for testing and comparing models from OpenAI SDK code, cannot offer this. Its responses leave thinking out. That holds for Claude 5 and later models and Claude Mythos Preview, which think by default, and equally for models such as Claude Sonnet 4.6 that need a `thinking` field.